A service wrapper is needed for a Claude ticket routing script under either integration approach. With push-based integration, the support ticket system sends webhook events that trigger the code. With pull-based integration, the code fetches the latest tickets on a schedule. The two designs differ in how routing starts, but both require you to wrap the script in a service.